`tools=["Read", "Glob", "Grep"]` helps protect a Claude Agent SDK reviewer against prompt injection. With only those three tools, the session has no shell and no network tool, so content the agent reads has nowhere to go but the reply itself. The reply is therefore the channel to watch. The Claude Cookbook's Python scheduled repository reviewer checks replies against an answer key in its notebook, and its `review.log` gets the same handling as the repository being reviewed.